IPv4 is the only IP version supported between the proxy and the upstream MCP server in an MCP tunnel on Claude Platform (research preview). By default that connection is further limited to the RFC1918 ranges `10.0.0.0/8`, `172.16.0.0/12`, and `192.168.0.0/16`. The egress range used from cloudflared, the outbound connector, to the tunnel edge belongs to a different hop and should not be confused with this one.